**Zero cache reads on a conversation that was cached a moment ago**

A new turn that reads nothing and bills the entire prompt as a 1-hour write, followed by a turn that reads it all, has a known cause. Anthropic reproduced the pattern in October 2026 on Claude Haiku 5.5, Claude Sonnet 5.5, Claude Opus 5.5 and Claude Fable 5.1, using the Messages API without tools. Only a system prompt cached at 1 hour since the first request escaped the rewrite. The cause is changing a 5-minute cached conversation to the 1-hour prompt cache duration midway.